Suppose your assertion callback lives at `https://app.example.com/assertion` and expects a client certificate, and your OAuth token endpoint at `https://login.example.com/oauth2/token` accepts the JWT bearer grant. A self-hosted Claude Managed Agents server can use the pair to obtain short-lived tokens for a model gateway: it fetches a signed assertion from the first address and swaps it for an access token at the second. Replace the `credentials` block in the server's settings file with this one, whose supplier is `oauth_exchange`:

```yaml
inference:
  credentials:
    supplier: oauth_exchange
    assertion:
      url: "https://app.example.com/assertion"
      auth: { type: mtls, cert_file: /etc/callback/client.pem, key_file: /etc/callback/client.key }
    exchange:
      token_url: "https://login.example.com/oauth2/token"
      grant_type: "urn:ietf:params:oauth:grant-type:jwt-bearer"
```